The rustup installer sets up Rust for building a Model Context Protocol (MCP) server with the `rmcp` crate. On macOS and Linux, run:

```bash
curl --proto '=https' --tlsv1.2 -sSf https://sh.rustup.rs | sh
```

On Windows, download `rustup-init.exe` from https://rustup.rs/ and run it. Afterward, verify the installation with the two commands below. The `rmcp` crate needs Rust 1.88 or higher.

```bash
rustc --version
cargo --version
```